Before an enterprise agent's first production run, Anthropic advises having a replica available for load testing with bursts and retries. The team should also obtain API access to every live system the agent will call and learn the connection and rate limits of each. These usually come from system owners, and progress can slow when an API has to be exposed or the replica provisioned. The article "Don't let infrastructure slow down your agent build" groups them as "backend access and capacity" on its week-one list.